An assistant controller at a school district heard from a friend that Claude can save a good request as a reusable command. She has a message that produces solid monthly variance commentary, but when she tried to save it that way, she found that skills are turned off for her.

Skills are written procedures that Claude follows for one task, and they are the usual way to repeat a finance request. When they are off for a user, the fallback is to keep the first message and reuse it. She holds on to the original text, which names the month, the cost center and the threshold for explaining a variance. After the next close, she changes those details to fit and sends the message again in a chat in her variance project.